A website-builder assistant does two jobs for shop owners: it reads contact-form submissions and edits the site's HTML templates, often while a slow site build is in progress. Some submissions contain tags dressed up to look official.

The build runs through async tools on the Claude Messages API, answered first with `status: "running"` and later with the outcome, and outside text can be mistaken for that outcome. One practice that lowers the prompt injection risk, without removing it, is to escape angle brackets in third-party text before it goes into a `tool_result`. In Python:

```python
safe = submission.replace("<", "&lt;").replace(">", "&gt;")
```

The contact-form tool applies this to every submission. The template tool skips it, because text that Claude must see exactly, such as source code that it edits, stays unescaped.